**SSH connections in Claude Science**

SSH is one of the ways to connect Claude Science to a machine of your own, and it works with Linux machines and Apple silicon Macs. Claude runs shell commands on the connected machine as you, with no sandbox around them. Whatever your account can do there, Claude can do too, which includes changing files and deleting them. In **Auto** mode, Claude doesn't stop to ask you before each command; an automated safety check reviews the command first instead.